**Team Profile: Anthropic's Product Design Team and Claude Code**

Anthropic's Product Design team used Claude Code at several points in a feature's life, according to the company's July 24, 2025 article "How Anthropic teams use Claude Code."

The earliest point was design itself, and the team had not expected it. Members used Claude Code to map out error states, logic flows and system statuses, which surfaced edge cases during design rather than in development. Anthropic credited the practice with improving initial design quality and saving the team hours of debugging later on.

Implementation began from Figma design files. Team members fed these to Claude Code and set up autonomous loops, in which the tool wrote code for the new feature, ran tests and kept iterating. They handed Claude abstract problems, let it work autonomously, and reviewed what it produced before making final refinements. One task turned the tool on itself: Claude built its own Vim key bindings, with minimal human review.

Testing and review formed the third use. Claude Code wrote comprehensive tests for new features, and the team automated Pull Request comments through GitHub Actions, so that Claude dealt with formatting issues and test case refactoring automatically.

Anthropic drew a general conclusion from all the teams it interviewed. It said Claude Code works best when attention goes to the human workflows the tool can augment, and that the most successful teams treated it "as a thought partner rather than a code generator." Those teams, by Anthropic's account, explored possibilities, prototyped rapidly and shared their discoveries across technical and non-technical users.